**Q: When I run the worker-classification skill from claude-for-legal, do I just get a verdict like "probably a contractor," or does it show its work?**

It shows its work. The skill, part of the employment-legal plugin in Anthropic's claude-for-legal GitHub repository and invoked as `/employment-legal:worker-classification`, tells Claude in Step 3 to take each classification test it researched and apply it to the facts gathered at intake. Every factor or prong of each test is scored explicitly, and summarizing is ruled out. The stated reason is that the attorney needs to see which factors are clean and which are problems. The factors themselves must be populated from the researched test. The skill file offers only a layout, and Claude is told not to draw the factors from it.